A hotel chain's purchasing manager asks, on a renewal call, whether guest questions sent through a concierge chatbot are already handled without being retained. The chatbot vendor runs on Claude Platform, and its admin accepted Anthropic's terms that morning, so the account rep is tempted to say yes.

The answer has to wait. The feature is zero data retention (ZDR) for end customers, meaning the vendor's own customers, such as this chain. Accepting the terms is only one step. The vendor may tell the chain that ZDR applies once all four of these are true:

1. ZDR access is on.
2. The vendor has recorded that the chain is eligible.
3. The chain is marked as eligible.
4. The chain's traffic has moved to a workspace with ZDR.

If even one item is still open, the rep should not say that ZDR applies.